`anthropic.Anthropic()` creates the Python client, and its `messages.create` call can meet Claude Sonnet 5.6's request requirements with no `thinking` argument at all. The example sets effort, which controls how much the model thinks, to `"medium"`:

```python
client = anthropic.Anthropic()

response = client.messages.create(
    model="claude-sonnet-5-6",
    max_tokens=4096,
    messages=[{"role": "user", "content": "..."}],
    output_config={"effort": "medium"},
)

for block in response.content:
    if block.type == "text":
        print(block.text)
```

The loop prints only blocks whose type is `"text"`. The stop reason is available as `response.stop_reason`.